Push-based and pull-based Claude ticket routing services route a ticket at different moments. A push-based service acts after the support ticket system sends it a webhook event: it classifies the ticket's intent and then routes it. A pull-based service follows a given schedule, retrieving the latest tickets and routing them at pull time. For the pull-based service, a pull frequency that is too low might make routing overly slow.